**Which computer use identifiers work with Claude Opus 4.8? I've only ever used `computer_20251124` and assumed it was the sole option.**

There are two supported routes to computer use, the capability that lets Claude operate a computer, on Claude Opus 4.8:

- `computer_toolset_20260801`, a toolset
- `computer_20251124`, a tool version

So `computer_20251124` remains supported on Claude Opus 4.8, but it is not the only choice, because the model also works with the `computer_toolset_20260801` toolset. Copy the identifiers exactly: the toolset name contains `toolset` and ends in `20260801`, while the tool version has no `toolset` segment and ends in `20251124`. For tasks inside webpages, Claude Opus 4.8 additionally supports the browser use tool, `browser_toolset_20260801`.